Midway through a run, a script that Ingrid wrote to pull Zoom meeting details for her university department starts getting permission errors. Her first instinct is to rerun it and hope the errors clear.

The preflight runbook of the `general` skill in the Zoom plugin for Claude prescribes a different step. Its decision tree says: "Scope/auth failures in execution -> pause and re-authorize with correct app type and scopes."

Ingrid stops the run. She checks whether the app is the correct type for the job; the runbook's credentials step names the two OAuth models to choose between, User OAuth and Server-to-Server OAuth. She then compares the scopes, the permissions the app was granted, with those her use-case requires. After re-authorizing with the correct app type and scopes, she resumes.